The Claude GitHub App is the starting point for adding a repository to @Claude, the agent that responds to `@Claude` tags in a connected chat surface. An admin installs the app on the repository, then adds the repo to an identity profile's repository permissions in admin settings, which gives sessions the ability to use it. After that, the admin may optionally add the repo to an agent scope's default sources so that it is auto-cloned into new sessions. The `config-guide` skill of the claude-tag-troubleshoot plugin gives the steps in this order.